An IT services firm runs Zoom Phone for a dozen small clients, each set up as a subaccount. A support engineer there is building one console to look up any client's call records and remove entries when needed.

For work across subaccounts, Zoom has the classic OAuth scope `phone_call_log:master`. The Zoom plugin's classic scopes reference, part of the oauth skill in `partner-built/zoom-plugin` of `anthropics/knowledge-work-plugins`, describes it as "View and manage all subaccounts' call logs." It is associated with three retrieval APIs, which are Get user's call logs, Get account's call logs and Get call log details. It is also associated with two deletion APIs, Delete a user's call log and Delete a user's call history. Since that single scope lists both lookup and deletion, the engineer's console can request `phone_call_log:master` for both features.